A `401` from the Claude API is what a request with the earlier access token gets within a few minutes of a Linked billing token refresh (Claude Platform OAuth, beta). A client in a sandbox can then reread the credentials file, where the customer's new OAuth token has been written, and resend. The TypeScript and C# SDKs, used on their own, let that one request fail instead. Sending it once more works with the new token, because the next request uses it.